Skipping the later part of a conversation is done with a query parameter, so the client has no need to download everything and discard messages. For a Claude Enterprise chat in the Compliance API, this request keeps messages updated before a cutoff and returns them in descending order:

```bash
curl --fail-with-body -sS -G \
  "https://api.anthropic.com/v1/compliance/apps/chats/claude_chat_01H5CWunD7RpVJ5bHa8RCkja/messages" \
  -H "x-api-key: $ANTHROPIC_COMPLIANCE_ACCESS_KEY" \
  -H "anthropic-version: 2026-10-21" \
  --data-urlencode "updated_at.lt=2026-04-10T09:00:00Z" \
  --data-urlencode "order=desc"
```

Get chat messages offers these range bounds as `created_at.*` and `updated_at.*`, each with `gt`, `gte`, `lt` and `lte`, and takes `order` as `asc` or `desc`.